**Do failed auth attempts against the Compliance API use up my rate limit?**

It depends on how the request failed. If authentication itself fails, the Compliance API rejects the request before it reaches the rate limiter, so no quota is spent. That covers a missing key, an unrecognized key, and a Claude API key sent where a Compliance Access Key or Admin API key is required.

A valid key without the scope that the endpoint requires is treated differently: the request costs one quota unit, and then you get the 403. The Security posture endpoint is the exception. It checks scope ahead of the rate limit, so a missing-scope 403 there consumes nothing.